Answering a review case under Claude's Enterprise Frontier Safeguards (EFS) means storing a response in your Amazon S3 bucket in a form that Anthropic can read. Keep the bucket's default encryption on the upload, since an object protected by a different KMS key is unreadable to Anthropic. The person writing it needs three permissions: `kms:GenerateDataKey` and `kms:Decrypt` on the bucket's key, and `s3:PutObject` on the destination folder. That folder is `review-responses/`, written as `review-responses/*` in the grant.